**I've been assuming every Claude model on Bedrock accepts `global.` in front. Any exceptions? Also, can Fable 5.2 use `eu`?**

One exception exists. The deprecated Claude Opus 4.1 (`anthropic.claude-opus-4-1-20250805-v1:0`) takes only the `us` prefix on Amazon Bedrock, so its inference profile ID is `us.anthropic.claude-opus-4-1-20250805-v1:0`.

Claude Fable 5.2 does take `eu`. It's one of three models that accept `global`, `us` and `eu` but not `jp` or `au`:

- Claude Fable 5.2: `anthropic.claude-fable-5-2`
- Claude Mythos 5.2 (limited availability): `anthropic.claude-mythos-5-2`
- Claude Opus 4.5 (deprecated): `anthropic.claude-opus-4-5-20251101-v1:0`

The prefix sets where AWS routes the request, so `eu.anthropic.claude-fable-5-2` is the ID you're after. Prefix support can grow, and AWS's Anthropic model cards list the IDs along with the regions where each works.